Can the secret already in the vault list staff projects, or only events? A developer adding a page to a ferry company's internal dashboard needs the answer before writing code, and nobody remembers how the secret was set up.

An existing Compliance API key reveals its scopes (permissions) in three places:

- **Prefix.** `sk-ant-api01-` marks an Enterprise Admin API key, called a Compliance Access Key when it holds only Compliance API scopes. `sk-ant-admin01-` marks a Console Admin API key.
- **Settings UI.** For a Compliance Access Key, open `claude.ai/admin-settings/api-access`, find **Keys**, and read the **Scopes** column. Console Admin API keys offer no selectable scopes.
- **Error text.** A call that exceeds the key's scopes returns a 403 `Missing required scopes` message, which lists what the key carries after `Got:`.

If the ferry secret is a Compliance Access Key, the **Scopes** column settles the question without a single request.